Approach A (Structure-Based Coordinates) in the anthropics/skills pdf skill begins with Claude reading form_structure.json, the structure extracted from a non-fillable PDF, and identifying four things. Label groups are adjacent text elements that form a single label, such as "Last" + "Name". Rows are found from labels with similar `top` values. Field columns are entry areas that start after the label ends, following this rule:

```
x0 = label.x1 + gap
```

Checkboxes need no calculation, since their coordinates are used directly from the structure.